**We've used the Claude API directly for a long time and now want billing through Google Cloud. Is there a way to flip our existing organization over to the Anthropic managed offering?**

There's no conversion. An existing Anthropic organization can't be turned into an organization for Claude Models on Google Cloud (Anthropic managed), and that includes one you use with the Claude API directly.

Plan the move as a cutover to a new organization, and create that organization first. Account setup does this: among its steps, you subscribe in Google Cloud Marketplace, enable the required services on your project, and click **Activate** on the Claude page in the Google Cloud console. The result is a separate Anthropic organization for that Google Cloud project.